**Manual** is the permission mode in which Claude asks you before it uses a new tool or opens a new site. It's one of two modes, alongside Auto, in unified Claude, where chat and Claude Cowork share a conversation. Manual doesn't mean every action gets a prompt: connector tools you've set to **Always allow** can still run without asking. Enterprise plans use Manual as the default, with one exception, the Cowork side panel in Chrome.